Unpaid Intern, a Claude marketplace plugin, shows six commands in its listing: `/briefing`, `/bro`, `/capture`, `/close`, `/connect` and `/debrief`. They appear under the heading "What's included," alongside a component named `unpaid-intern`, and each command has a one-line description of what it does for the user.